# Annotated listing: the outer shell of a Python browser loop

Set aside the handling of individual calls, and a short shell remains of an agent that uses the beta browser toolset in the Anthropic Python SDK without the tool runner. Here `MyBrowser` is your driver (a subclass of `BetaAbstractBrowserToolset20260801`), `backend` is your wrapper around a browser automation library, `url_policy` is your check for `navigate` calls, and `client` is an `Anthropic` client.

```python
MAX_TURNS = 10

with MyBrowser(backend, url_policy=url_policy) as browser:  # (a)
    messages = [{"role": "user", "content": "Open example.com"}]
    for _ in range(MAX_TURNS):  # (b)
        response = client.beta.messages.create(
            model="claude-opus-5-6",
            max_tokens=1024,
            tools=[browser],  # (c)
            messages=messages,
        )
        messages.append({"role": "assistant", "content": response.content})
        calls = [  # (d)
            block
            for block in response.content
            if block.type == "tool_use" and block.toolset_name == browser.toolset_name
        ]
        if not calls:  # (e)
            break
        ...  # answer each call, then append the results as a user message
```

**(a)** One line does two jobs. The `url_policy=url_policy` argument attaches the policy when the driver is built, so dropping the tool runner doesn't move the policy anywhere else. The `with` statement treats the driver as a context manager, which is how this loop closes it.

**(b)** The range caps the agent at ten requests. Each goes to `claude-opus-5-6` with `max_tokens` set to 1024.

**(c)** Python takes the driver object directly. The TypeScript SDK differs here, because its request needs `tools: [browser.toJSON()]`.

**(d)** Two tests decide whether a block belongs to this driver: its type is `tool_use`, and its `toolset_name` matches the driver's own.

**(e)** A response containing no such block leaves `calls` empty, and `break` ends the conversation before the cap is reached.